To make name lookups faster, a bike-share analytics team runs a small resolver on each node of its Azure Kubernetes Service (AKS) cluster. After limiting its agent's sandboxes to a short list of hosts, the team sees them refuse to start, with `169.254.10.10` in the log.

That address is LocalDNS on AKS, which also uses `169.254.10.11`. Sandboxes of self-hosted Claude Managed Agents test both addresses on TCP port 53 in `closed` and `gateway` egress modes, along with NodeLocal DNSCache at `169.254.20.10`. Reaching any of them stops the start.

The remedy is to turn off the node's DNS server: LocalDNS here, NodeLocal DNSCache on a cluster that uses it. NodeLocal DNSCache can also answer at the cluster DNS address, so it may be responsible when that address is the one logged. Afterward, update any `gke.dns` value in `cma-values.yaml` to match the new setup.